**Replaying a list of argument sets against an MCP tool**

To run a load test over a prepared list of inputs, write each argument set as a JSON object on its own line and pass the file to the MCP Inspector with `--load-args-file`. Calls work through the rows in order, cycling, or draw one at random under `--load-args-random`. Arguments from `--tool-arg` and `--tool-args-json` serve as the base, a shared key takes the row's value, and any placeholders in the row are filled in.

```bash
mcp-inspector --cli <server> --method tools/call --tool-name search \
  --tool-arg query=mcp --load --load-args-file args.ndjson \
  --load-args-random --load-duration 30
```